By the time a runtime error message appears in Claude Code, the retries that apply to that failure have already been made. Temporary problems get as many as 10 further attempts, spaced out with exponential backoff, and the user sees the error only afterward. Failures that interrupt Claude's response midway are the exception, since Claude Code re-sends some of those requests and not others. This mechanism is Claude Code's automatic retry behavior.